Claude's paid plans differ in billing cycle and payment method. Pro and Team can be billed monthly or annually, Max and Ultra are billed monthly only, and both Enterprise plans, self-serve and sales-assisted, are billed annually. Every paid plan accepts credit cards. ACH payment is available only on the two Enterprise plans. Team and Enterprise allow adding seats midterm.